**When "nearly every time" isn't enough in Claude Code**

Consider a project where the generated client in `src/gen/` must never be edited, or where the license-header script must run after each file is created. A line in the prompt or in `CLAUDE.md` gets Claude to comply almost always, but no wording removes Claude's discretion on an individual turn. Project-specific rules like these are the job of deterministic controls, which the user configures and Claude Code, the harness, applies.